# Claude Fable 5.1 and Claude Mythos 5.1: specifications, price, and conditions of use

Anthropic launched Claude Fable 5.1 (`claude-fable-5-1`) on September 1, 2026, as the successor to Claude Fable 5. It is intended for long-running agentic coding, knowledge work, and research. A companion model, Claude Mythos 5.1 (`claude-mythos-5-1`), launched the same day for participants in Project Glasswing.

The two models share their main specifications. Each has a 1M token context window by default, produces up to 128k output tokens, and uses adaptive thinking that is always on.

Both cost $10 / $50 USD per million tokens (MTok) for input and output, which matches Claude Fable 5. The pricing change is in prompt caching. A cache read costs $0.25 USD per million tokens on these two models, or 0.025x the base input price, whereas other models charged 0.1x at the time of the launch. Cache write pricing did not change. Because the read price depends on the model, a cost estimate has to use the rate for the model being called.

Claude Fable 5.1 is offered on five platforms: the Claude API, Claude in Amazon Bedrock, Claude Platform on AWS, Claude Models on Google Cloud (Google managed), and Claude in Microsoft Foundry.

Two conditions come with using either model. The first concerns retention: like Claude Fable 5, both require 30-day data retention, and neither is available under zero data retention unless Anthropic expressly authorizes it. The second concerns marking of output. Text that Claude Fable 5.1 or Claude Mythos 5.1 generates carries Anthropic's text watermark. Supported image, video, and audio files that Claude produces through the code execution tool carry C2PA Content Credentials when they are retrieved through the Files API on the Claude API. Neither form of marking requires a change to requests or to response handling.